**Leaving the live site untouched during agent work**

A user who wants Claude to work on a Webflow page without altering what is live can direct the agent to a private copy of that page. The Webflow listing on the Claude marketplace states that, with the agent pointed there, "your live site stays untouched while you work." Webflow's name for this private copy is a page branch.